validate-data, the review skill in Anthropic's Data Analyst plugin, devotes step 6 of its workflow to the narrative and conclusions of an analysis. Claude reviews whether the conclusions are supported by the data shown, whether alternative explanations are acknowledged, and whether uncertainty is communicated appropriately. It also checks that recommendations follow logically from the findings and that the level of confidence matches the strength of the evidence.